Step 3 of Task 5 (Report Assembly) in the initiating-coverage skill is titled Write Quantitative Sections. The skill belongs to the equity-research plugin in Anthropic's anthropics/financial-services repository. Claude is told to write five pieces that interpret the financial model, in a fixed order: Financial Analysis (1,200-1,800 words), Projection Assumptions (2,000-3,000 words), Scenario Analysis (1,500-2,000 words), Growth Drivers (800-1,200 words) and Valuation Methodology (800-1,200 words).